**Need an example config: remote M365 connector, no sending mail, no creating events, no SharePoint uploads.**

This `managedMcpServers` entry for Claude Desktop on 3P blocks those three write tools:

```json
{
  "name": "m365",
  "url": "https://microsoft365.mcp.claude.com/mcp",
  "transport": "http",
  "oauth": {
    "clientId": "APPLICATION_CLIENT_ID_FROM_STEP_2",
    "tenantId": "DIRECTORY_TENANT_ID",
    "scope": "api://07c030f6-5743-41b7-ba00-0a6e85f37c17/access_as_user offline_access"
  },
  "toolPolicy": {
    "outlook_send_mail": "blocked",
    "outlook_create_event": "blocked",
    "sharepoint_upload_file": "blocked"
  }
}
```

Replace the `clientId` placeholder with the client ID of the app registration you created in your own Microsoft Entra tenant, and the `tenantId` placeholder with your Directory (tenant) ID. The connector has other write tools, which Anthropic's Microsoft 365 connector security guide names, so this entry doesn't make it fully read-only. Blocks also leave the scopes approved in Entra untouched, so pair them with an Entra control to limit the user's account on other devices.